**How to prepare for EFS customer-owned storage on Google Cloud Storage**

Enterprise Frontier Safeguards (EFS) is in beta. Its customer-owned storage can hold a workspace's Sealed Safety Data in a Cloud Storage bucket in your own cloud account. Your team can't read that data, even though the bucket is yours. Work through these steps before you build anything.

1. **Confirm EFS access.** On Claude Platform, an organization with access sees EFS on the Programs page of the Claude Console, with a **Configure** button.
2. **Check that you can connect a bucket.** On Claude Platform, open the Data retention page with **Organization** selected at the top, find **Connect storage**, and try to select **Google Cloud Storage**. If you can't, contact your Anthropic account team before beginning setup.
3. **Find an Organization Admin.** This person gets the setup file and connects the bucket. On Claude Models on Google Cloud (Anthropic managed), the admin is someone holding `roles/claude.admin` on the Google Cloud project whose organization will use the bucket.
4. **Pick a project.** Use one where no automation removes custom roles, grants, or buckets.
5. **Install the tools.** You need Terraform 1.9 or later and the Google Cloud CLI.

Setup then proceeds in three parts. First you check your Google Cloud organization policies, next you create and test the bucket, and last you use the bucket in a workspace.